**Q: I'm new to this and a bit nervous. I heard the PaidSync connector can touch ad accounts, so I take it that it just goes ahead and changes things on its own?**

It does reach ad accounts, but its listing says it doesn't make changes without your approval. The PaidSync connector comes bundled with Google Search Console by PaidSync.ai, a plugin in the Claude marketplace, where it offers a live way of working in place of Search Console exports. According to the plugin's listing, the connector also manages ad accounts. The listing states that any change the connector makes is shown to you first and is made only after you approve it.